**Ten turns into a long Claude Fable 5.1 session with a big cached prefix, I want the model to think differently hard. Do I have to sacrifice the cache to do that?**

You don't. The feature to use is per-message effort, which is available for Claude Fable 5.1. It changes the effort level partway through a conversation without invalidating the prompt cache. Effort is the setting that steers adaptive thinking, the always-on mode in which Claude Fable 5.1 decides how much to think, and it defaults to `high` on the Claude API.

Keeping the cache intact matters for cost. On Claude Fable 5.1, a cache read is $0.25 per million tokens, while writing to the cache costs $12.50 (5-minute) or $20 (1-hour) per million.